Extended thinking pauses and proxy buffering can leave a stream quiet, so Claude Code enforces a floor of five minutes (`300000` ms) when you explicitly set the idle timeout for its streaming watchdogs. A smaller number is raised to that floor without any message. At the other end, the byte-level watchdog uses at most 30 minutes. The variable subject to these bounds is `CLAUDE_STREAM_IDLE_TIMEOUT_MS`, which tells both the event-level and byte-level watchdogs when to close a stalled connection. If `CLAUDE_BYTE_STREAM_IDLE_TIMEOUT_MS` is set too, it wins for the byte-level watchdog.

```bash
export CLAUDE_STREAM_IDLE_TIMEOUT_MS="300000"
claude
```